`invalid_scope` and `invalid_grant` are two refresh errors in signing in with Claude (a Beta Service) that call for different fixes. The first says the refresh requested a scope the person never approved: omit `scope`, or limit it to approved scopes. The second says the refresh token has expired or is no longer valid, and the way forward is to sign the person in again.